Before sending each request, a budgeting app estimates cost by counting tokens. After its developer changed the model from Claude Haiku 4.5 to Claude Sonnet 5.6, even that estimate started failing. The request insisted that the model use a spending categorization function.

The cause is forced tool use, meaning a `tool_choice` of type `any` or `tool`. Claude Sonnet 5.6 does not support it and answers with a 400 error, on the token counting endpoint as well as on ordinary Messages API calls:

```text
tool_choice: type "tool" and "any" are not supported for this model.
```

The field is `toolChoice` in Java and PHP, and `ToolChoice` in C# and Go. Code coming from Claude Sonnet 5, Sonnet 4.6, Sonnet 4.5, Sonnet 4, Haiku 5.5 or Haiku 4.5 meets this breaking change. The replacement starts with `tool_choice: {"type": "auto"}` and a prompt that says when to use the tool.